`option_template_list` is the LSEG tool that the `/analyze-option-vol` command calls in step 3 of its workflow, named Discover Option Templates. The command, part of the LSEG Financial Analytics Plugin, calls it for the underlying asset and uses the result to identify the available option types, expiries and strikes. This step comes after the volatility surface is generated and before the option is priced.